**Moving a prototype from the Messages API to Claude Managed Agents. Do my domain filters carry over under new names?**

The names stay, but their location changes. Both products use `allowed_domains` and `blocked_domains` to restrict web tools. With the Messages API, you attach them to the `web_search` or `web_fetch` tool inside the request. With Claude Managed Agents (beta header `managed-agents-2026-04-01`), you attach them to the agent toolset, `agent_toolset_20260401`, on the `web_search` and `web_fetch` entries of its `configs` array. Check your list lengths during the move: a Managed Agents list holds 64 domains at most, so a longer list has to be trimmed before you put it on the toolset.